A developer at a podcast hosting company installed audio utilities on the machine that runs his self-hosted agent's API, expecting the agent's shell commands to execute there. They don't.

In self-hosted Claude Managed Agents, that machine runs the server, `cma-server`, and the server never runs an agent's shell or file tools. Its jobs are different. It serves the Managed Agents API, runs the agent loop, and stores agents, sessions, and each session's history. Whenever the agent needs the model, `cma-server` calls your inference provider, the place where the model runs, which is the Claude API by default.

Shell and file tools are executed by workers, programs that take work from the server and run those tools in your sandboxes. The developer's audio utilities therefore belong in the sandboxes where the workers run the agent's commands.